Everything at Mei's agricultural analytics company runs in a Google Cloud project, including its Anthropic-managed access to Claude. Asked for a list of the organization's key configurations, she starts hunting for an Anthropic API key, although she already works with gcloud every day.

For Google Cloud (Anthropic managed), the beta List External Keys endpoint is called through `claude.googleapis.com`, and the bearer token is an access token printed by gcloud:

```bash
curl https://claude.googleapis.com/v1/projects/$ANTHROPIC_GOOGLE_CLOUD_PROJECT/locations/global/claudeOrganization/invoke/v1/organizations/external_keys \
    -H 'anthropic-version: 2026-10-21' \
    -H "Authorization: Bearer $(gcloud auth application-default print-access-token)"
```

The URL names the project through `$ANTHROPIC_GOOGLE_CLOUD_PROJECT`, uses the location `global`, and places the usual path `/v1/organizations/external_keys` after `claudeOrganization/invoke`. The shell runs `gcloud auth application-default print-access-token` and inserts its output into the `Authorization` header. Mei sets the project variable, runs the command, and reads the external key configs from `data`.